About 40% is the saving Anthropic cites when comparing two of its Opus models on typical workloads that are billed by token, with usage credits counted among them. The baseline in the comparison is Claude Opus 5, and the model that costs less is Claude Opus 5.5. Anthropic states the number in its description of "Opus 5.5 for Work," an on-demand webinar on what changed in the newer model and how to use it at work.